The Claude sign-up message "The email you used is either associated with an existing account or an account that was active within the last 30 days" has a specific cause made of two parts. The person has a deleted Claude account, and there have been multiple attempts to create new accounts with the same email address. That combination of a deletion and repeated sign-up attempts on one address is what produces the message.